A security engineer at a logistics company writes a quarterly script that reports how Claude is configured across Slack, and wants to call the output complete. The Claude Tag API, in beta for Claude Enterprise organizations only, is the right base: it returns settings for workspaces and channels and shows where each Claude Tag Bundle (a named set of access such as connectors and repositories) is attached.

By itself, though, the report has holes. The API can miss some Bundle attachments, some Bundles, some channels and some Slack Enterprise Grid workspaces, and Claude's behavior in channels shared across Grid workspaces can differ from what the API returns. The engineer should add a manual pass in claude.ai, which covers attachments to anything other than channels and workspaces, along with Grid workspaces that aren't set up.